# Five mistaken beliefs about Claude Tag Bundles

Bundles give Claude a named set of access (connectors, repositories, plugins, credentials, domains) and optional instructions in the Slack channels and workspaces where they are attached. Administrators new to the Claude Tag API, a beta open only to Claude Enterprise organizations, may arrive with assumptions that don't hold.

**"Detaching from a channel cuts off access there."** It does so only when no other attachment reaches the channel. If the same Bundle is also on the channel's workspace, Claude keeps the access. See where the Bundle is attached first: that reveals the other attachments and gives the ID of the Bundle target, the name for a single attachment.

**"A Bundle's instructions are the channel's instructions."** They are two different things. A channel or workspace has its own instructions, and a Bundle's text is kept separate from them.

**"An admin key can fetch stored credentials in full."** No scope changes this: none of the endpoints returns a credential's secret, so a Bundle's secrets can't be read back.

**"Sharing a channel has no effect on Bundles."** Once a channel is shared with another workspace, the Bundles that apply there change. A record of a channel's access made before the sharing may no longer be accurate.

**"Bundle edits leave no trail."** A change to a Bundle records events in the Claude Tag Activity Feed.

Two of these, the first and the fourth, share a root. A channel's direct attachments are not the whole picture of what Claude can use there, because the workspace's attachments and the channel's shared status also matter.